A solar installer wants its quick layout-drafting model to get guidance from a smarter one on tricky roofs. The developer's first attempt gave the helper a custom name, `roof_expert`, and left out which model it should be.

The advisor tool fits, and its definition has three required strings. It is a Messages API beta in which an executor model consults an advisor model mid-generation. In the Python SDK:

```python
client = anthropic.Anthropic()

response = client.beta.messages.create(
    model="claude-sonnet-5",
    max_tokens=16000,
    betas=["advisor-tool-2026-03-01"],
    tools=[
        {
            "type": "advisor_20260301",
            "name": "advisor",
            "model": "claude-opus-5-6",
        }
    ],
    messages=[{"role": "user", "content": "Draft a panel layout for a hip roof."}],
)
```

`type` must be exactly `"advisor_20260301"` and `name` exactly `"advisor"`, so `roof_expert` is not allowed. The tool's `model` is the advisor's model ID. It has to form a valid pair with the executor, here Claude Sonnet 5, and advisor calls are billed at that advisor model's rates.